**`processed_at` on user events in Amazon Bedrock sessions**

`processed_at` is a date-time field on events in Managed Agents sessions on Amazon Bedrock (beta), recording when the event was processed. It is optional on `user.message`, `user.interrupt`, `user.tool_confirmation` and `user.custom_tool_result` events, because these omit it for as long as the event is queued. Code that parses results from the List Events endpoint should allow for the field being absent on those four types.